A data engineer at a freight company comes back from leave and wants to see which memory cleanup jobs his teammates kicked off while he was away, starting with the most recent. He doesn't have any IDs written down.

Those jobs are dreams in the Claude API's beta Dreams feature: asynchronous jobs that use past sessions to produce a reorganized version of a memory store. One request lists them:

```
GET /v1/dreams
```

The endpoint returns the dreams in the workspace, and it orders them newest first, so the latest work appears at the start of the list. A dream that someone has archived is hidden from this default list, so it won't appear among the results he sees.